Anthony Maggio, Chief Product Officer at Runway, described how the difficulty in AI video shifted: "Media models improved so much that the hard part stopped being 'can the model make this shot' and became 'can anyone direct ten models to make one coherent piece.'" Before Runway Agent, professional results required knowing which media model suited each shot, how to prompt each one and how to hold continuity across all of them, and only a few creative experts had that knowledge.